Mei runs facilities for a mid-sized architecture firm. The office move has come up in the finance channel, the IT channel and the general channel, and she can't tell what was agreed and what is still open. She has to book movers soon.

Two instructions in the Slack plugin's `find-discussions` command, a partner-built command in Anthropic's knowledge-work-plugins repository, fit her problem. The first tells Claude to group related discussions together if they span multiple channels, so related conversations about the move would appear as a group. The second tells Claude to "Highlight any conclusions, decisions, or unresolved questions."

When Mei runs the command with the office move as the topic, Claude is directed to bring the related finance, IT and general threads together and to call out whatever they concluded, decided or left unanswered.